`claude plugin test` selects test files by their names. Under the directory of a mod (a Claude Code plugin whose code registers event handlers), it runs every file whose name ends in `.test.ts` or `.test.tsx`. When a test fails, the command exits with status 1. The directory it searches is the one you pass as an argument, or the current directory if you pass none.

```bash
claude plugin test ./first-mod
```